**Q: I found a file called `lifecycle-flow.md` in the Zoom plugin for Claude. What does it cover?**

It is the RTMS Lifecycle Flow document in the Zoom plugin, a partner-built Claude plugin in the anthropics/knowledge-work-plugins GitHub repository, at `partner-built/zoom-plugin/skills/rtms/concepts/lifecycle-flow.md`. RTMS is the Zoom feature that streams media to your server over WebSockets. The document traces the complete flow from the start of a Zoom meeting, webinar or Video SDK session to media streaming. The stages run in order: Zoom sends a webhook, your server does a handshake on the signaling WebSocket, then a handshake on the media WebSocket, then sends a Client Ready message. After that it receives media data, answers heartbeats, and finally closes sockets and cleans up when the stream stops.